**Is `end-run` a kind of pause? I'd like to halt a dynamic workflow run on self-hosted Claude Managed Agents and pick it up tomorrow.**

It's permanent: a run that you end can't be resumed. If you still want to end it, take the `cma-server sched` command that lists open runs and replace `runs` with `end-run <session-id> <run-id>` for one run, or `end-run <session-id> --all` for all of a session's runs. On Kubernetes (with the earlier object names if `earlierNames: true` is set):

```bash
kubectl -n cma-server exec deployment/cma-server -- /usr/local/bin/cma-server sched -config /etc/cma-server/config.yaml end-run <session-id> <run-id>
```

Afterward, the session's agent can still start another run. Archiving the session prevents that, so save any files you need and then archive it. Dynamic workflows are in beta.